# Troubleshooting: a long Claude API agent loop keeps accumulating tokens

**Symptom.** An agent built on the Claude API runs for many turns, and bulky results, such as tool outputs, pile up in its context and drive the cost per completed task.

**First check: where does the bulk come from?** Results that build up across the whole loop call for trimming the context. Bulk that comes from one self-contained step calls for isolating that step.

**Fix A: trim the context.** The server-side options are context editing and compaction. The client-side option is a prune, in which your code removes old material at natural boundaries in the task. That prune must be gated on models that run the preserved-thinking check, for the reason given below. None of these options is worthwhile when loops are short, or when the model still needs the content that would be cleared.

**Fix B: isolate the step.** Hand the self-contained step to a subagent, a separate model context that does the work and holds the bulky intermediates. The subagent can optionally run on a cheaper model. Avoid this when the model making the decision needs those intermediates in front of it to judge well.

**Follow-on symptom: cache reads fell after Fix A.** Each edit to the context breaks the prompt cache from that position forward, whichever side performs it. Count that loss against the tokens that the edit removes.

**Follow-on symptom: thinking was invalidated after a prune.** On models that run the preserved-thinking check, changing earlier turns from the client invalidates the thinking that follows them, in addition to breaking the cache.

**Verification.** Apply one fix per diff, re-run the eval that covers this traffic, and read pass rate together with cost per task. Revert a fix that saves money but gives back accuracy.